**The Defensive coding rule and system boundaries**

Defensive coding is the rule in Anthropic's anti-overengineering sample prompt that decides where checks belong. It is aimed at Claude Opus 4.5 and Claude Opus 4.6, which have a tendency to overengineer:

```text
- Defensive coding: Don't add error handling, fallbacks, or validation for scenarios
that can't happen. Trust internal code and framework guarantees. Only validate at system
boundaries (user input, external APIs).
```

Validation is not removed entirely; it stays at the edges, where outside data comes in.